Worried that a single bad entry would sink the whole run, the developer of a crossword app resubmits all 8,000 clue-writing requests to Claude whenever any of them fails.

With the Message Batches API, which processes Messages requests asynchronously, that is unnecessary. Every request in a batch is handled independently. No data leaks from one request to another, and a failure in one leaves the processing of the rest untouched.

The retrieved results show what happened to each request individually. Each has a `result` field indicating one of four outcomes: `succeeded`, `errored`, `canceled`, or `expired`. Results marked `errored` come with additional error information. The app can save the clues that succeeded, read the error details for those that errored, identify the unfinished entries by their `custom_id` (the unique ID given to each request), and submit only those in a new batch.